Contractors send a construction-bidding platform RAR archives full of Word documents, old Excel files and PDFs. The platform maintains one converter per format just to get text in front of Claude, and another script to build the final slide deck.

Much of that pipeline can move into the Claude API's code execution tool, where Claude processes uploaded files in a sandboxed container. Its pre-installed file-processing libraries include pyarrow, openpyxl, xlsxwriter, xlrd, pillow, python-pptx, python-docx, pypdf, pdfplumber, pypdfium2, pdf2image, pdfkit, tabula-py, reportlab[pycairo] and Img2pdf. The container also ships command-line tools such as unzip, unrar, 7zip, bc, rg (ripgrep), fd and sqlite.

For a bid package, Claude can unpack the archive with unrar, read documents with python-docx, pull PDF tables with pdfplumber and build the deck with python-pptx. A format that needs some other package is out of reach, since the container has no internet access and nothing can be installed at runtime.